Who decides the shape of Claude's reply when an application expects JSON? The developer can, by writing a JSON schema and including it in the request to the Claude API. With a supported model, for example `claude-sonnet-5-6`, the response then follows that schema. A reply about a customer review, for instance, can be required to carry a category and a sentiment. Claude Platform names this capability structured outputs, and its status is stable.